Mechanics at a chain of repair shops talk to a diagnostic assistant built on the Claude API. The developer turned on prompt caching weeks ago, but the logs show no cache reads.

The code that runs the conversation loop is the place to look, with two questions in mind. First, is a cache breakpoint set at all? Second, does anything edit, trim or reorder the earlier messages, the `system` prompt or the `tools` list between one call and the next? Those changes commonly defeat caching.

In this shop's code, the breakpoint exists, but `tools` is rebuilt on every turn and comes out in a different order. `/claude-api latency-optimize` does this same reading: it reports where the change happens, or says plainly that nothing changes. When something does change, it offers `/claude-api preserved-thinking-migration` once.